The efficiency ratio is the metric ABC Legal tracks for its Claude Managed Agents: the value an agent delivers measured against what it costs to run. Every agent reports its own value, in hours and dollars, to a data warehouse on each run. Anthropic's August 17, 2026 story says the agents follow a J-curve. They often start underwater while new and running larger models, then flip positive as the team writes evals, moves to cheaper and faster models, and trims tokens.